A real estate platform uploads floor-plan documents for use with Claude, and a cleanup script lists and deletes old ones every hour. The developer gave each kind of call its own throttle, yet uploads get rate limited whenever the cleanup runs.

Files API requests on the Claude API have one per-organization rate limit. Upload, list, retrieve, download, and delete operations all share it, so a busy cleanup script uses capacity that uploads also need. The fix is a single throttle that covers all five operations for the organization, with the cleanup paced to leave room for uploads.

This limit is separate from the Messages API rate limits, so headroom on Messages API requests or tokens says nothing about Files API capacity. The current value is published under Files API rate limits.